**One ticket to IT instead of three**

At a city library, every access request takes IT a week. The developer of a "what should I read next" kiosk wants to list everything in a single ticket before connecting Claude through the library's Google Cloud project.

For Claude Models on Google Cloud (Anthropic managed), the ticket needs three items:

1. **On the billing account:** permission to purchase in Google Cloud Marketplace, used for the subscription.
2. **On the project:** permission to enable services, used to turn on `claude.googleapis.com` and `anthropic-managed-claude.cloudpartnerservices.goog`.
3. **An IAM role that opens the Claude Console:** needed for the fourth and last setup step.

The third item should name the role. Three predefined roles exist, and `roles/claude.admin` on the project is the only one that opens the Claude Console. With `roles/claude.user` or `roles/claude.viewer`, the developer couldn't complete that step.